# Worked example: a saved Fable 5.1 setting after a Claude Code upgrade

Three developers each have `claude-fable-5-1`, the model ID of Claude Fable 5.1, saved as the model in their Claude Code user settings. All three upgrade to v2.1.321 or later.

**Mara, on a Max plan.** The first time she runs the new version, the saved value moves to the `fable` alias, which gives Fable 5.2. The startup model line in her terminal can show `(auto-updated)` once. Pro and Ultra plans behave the same way. Her sessions now start at Fable 5.2's default effort unless she has set a level for it.

**Devon, on a Team plan.** His move waits for his organization's settings, so it can come at a later startup or never. If it happens, it applies from the next session and no `(auto-updated)` line appears. He runs `/model` to check his model. Enterprise plans follow this pattern too.

**Priya, on a Console account.** Her setting keeps `claude-fable-5-1`. The value is also kept on third-party providers and in project, local, or managed settings.

Fable 5.1 and Fable 5 are selected by model ID. On the Anthropic API, the choices are `/model claude-fable-5-1`, `/model claude-fable-5`, or a launch flag:

```bash
claude --model claude-fable-5-1
```

On other providers, a developer uses the provider's model ID or pins it with `ANTHROPIC_DEFAULT_FABLE_MODEL`. Fable 5.1 needs Claude Code v2.1.257 or later.